# RNA and ATAC Preprocessing Compared in the MultiVI Pipeline

The `analyze_multiome` function in the MultiVI reference of the scvi-tools skill (bio-research plugin, anthropics/knowledge-work-plugins) prepares RNA counts and ATAC peaks differently before MultiVI, a deep generative model for multiome data, learns a joint representation of them.

| | RNA | ATAC |
|---|---|---|
| Filter | `sc.pp.filter_genes(adata_rna, min_cells=3)` | `sc.pp.filter_genes(adata_atac, min_cells=10)` |
| Stored in `layers["counts"]` | Counts | Binarized accessibility |
| Features kept | Highly variable genes (HVGs) | Peaks with the highest summed accessibility |
| Default limit | `n_top_genes=4000` | `n_top_peaks=50000` |

RNA data is always subset to its HVGs, and the selection method depends on whether a batch column is given. A `batch_key` leads to `flavor="seurat_v3"` on the counts layer. Without one, the function normalizes and log-transforms, picks HVGs, and then copies the counts back into `adata_rna.X`:

```python
if batch_key:
    sc.pp.highly_variable_genes(
        adata_rna, n_top_genes=n_top_genes,
        flavor="seurat_v3", layer="counts", batch_key=batch_key
    )
else:
    sc.pp.normalize_total(adata_rna, target_sum=1e4)
    sc.pp.log1p(adata_rna)
    sc.pp.highly_variable_genes(adata_rna, n_top_genes=n_top_genes)
    adata_rna.X = adata_rna.layers["counts"].copy()
```

ATAC data follows one path regardless of batch. Every positive value becomes 1, and peaks are trimmed only if more than `n_top_peaks` remain after filtering:

```python
adata_atac.X = (adata_atac.X > 0).astype(np.float32)

if adata_atac.n_vars > n_top_peaks:
    peak_acc = np.array(adata_atac.X.sum(axis=0)).flatten()
    top_idx = np.argsort(peak_acc)[-n_top_peaks:]
    adata_atac = adata_atac[:, top_idx].copy()
```

The two limits are the levers for two problems listed in the reference's troubleshooting table, and they pull in opposite directions. Poor clustering is attributed to too few features, and the listed fix is to raise `n_top_genes` or the number of top peaks. A memory error is attributed to a large ATAC matrix, and the listed fix is to lower the peak count and use sparse matrices.